**Our connector links out to a partner's site and to another company's mobile app. Can I add those to the allowed links so Claude doesn't prompt users?**

No. In a Claude Connectors Directory submission, every origin and URI scheme on the allowed link URIs list must be owned by the submitting organization. That list is what Claude uses to suppress the **Open external link** confirmation for connectors that use `ui/open-link`. Third-party domains can't be listed, and neither can URI schemes registered to apps you don't publish. Any entry you don't own is removed during review.

Your web links to the partner's site will still work. Users are asked to confirm before each one opens, as with any web destination you haven't declared.